**Cowork's virtual machine on Windows (Claude for Government)**

Cowork is the agentic workspace in Claude Desktop. On Windows devices where Claude Desktop is connected to Claude for Government, Cowork runs the shell commands that Claude issues inside a dedicated virtual machine. The app manages this virtual machine on each device, and Advanced file analysis in Chat uses the same one. Users have nothing to install for it. The requirement falls on the hardware and policies instead: each device must be able to start the virtual machine.